**My voice agent is already configured in Retell. I assume bringing it to Speko means rebuilding it by hand?**

Not necessarily. Through the Speko plugin in the Claude marketplace, Claude can take an existing config and turn it into a Speko draft. Speko's listing names four config sources for this conversion: Vapi, Retell, LiveKit and Pipecat. Your Retell config is one of them, so you can ask Claude to convert it. The listing describes the result as a draft on Speko, so the conversion gives you a Speko version to start from.